**How does QuickDesign keep the same voice across several generated clips?**

It uses an audio reference, which the QuickDesign UGC video pipeline calls `audio_urls`. After Segment 1 is rendered with Seedance 2.0 reference-to-video and approved, its audio is extracted:

```bash
quickdesign video extract-audio <seg1.mp4> -o <seg1-audio.mp3>
```

That file is then passed as `--reference-audio <seg1-audio.mp3>` to Segments 2..N, and Seedance 2.0 natively matches the voice character across all of them. As evidence, the pipeline document reports that in validation the ZCR, the measure it uses to compare segment audio, stayed within about 0.001 of the Segment 1 baseline. Single-segment videos skip the extraction step.